Prompt caching for the system prompt in the TypeScript Agent SDK is set up differently depending on the kind of prompt. If you use Claude Code's preset prompt and want better cache reuse across machines, have the per-session context moved into the first user message by setting `excludeDynamicSections: true` in the preset object. If you write a custom prompt and want its unchanging text cached, pass `systemPrompt` as a string array and separate the static entries from the per-request ones with the exported `SYSTEM_PROMPT_DYNAMIC_BOUNDARY` constant.

```typescript
const presetOptions = {
  systemPrompt: { type: "preset", preset: "claude_code", excludeDynamicSections: true },
};

const customOptions = {
  systemPrompt: [fixedRules, SYSTEM_PROMPT_DYNAMIC_BOUNDARY, requestDetails],
};
```